A software architect is designing an AI system that falls in Europe's high-risk category, and he asks whether a line in the user manual telling staff to double-check results would do. As Anthropic's Enterprise AI Transformation Guide for Life Sciences describes the EU AI Act's high-risk requirements, human oversight must be built into the architecture. The guide names three conditions: people can interpret outputs, they can override them when needed, and they are trained to do so. A note in a manual doesn't put interpretation or override into the design, and training has to accompany both. The guide lists a further requirement: robustness, accuracy and cybersecurity appropriate to high-risk systems, with monitoring after deployment. His plan therefore needs monitoring that continues past go-live. Per the guide, these requirements apply to certain life sciences AI systems at organizations operating in Europe or serving European patients.